Threshold compaction, in beta on the Claude Messages API, rides along with the requests an application already sends. The token threshold is part of an ordinary request, and if input tokens reach it, the API summarizes older context partway through handling that same request. An application therefore makes no dedicated summarization call of its own to obtain the summary.